An ML engineer's evaluation harness routes its calls through LiteLLM, and she is tempted to vary reasoning with the library's generic, provider-neutral option. The sweep guide in the eval-audit-and-sweep skill, part of the "Picking the Right Model" workshop materials, advises against LiteLLM's `reasoning_effort` kwarg. That kwarg maps to the legacy `thinking.type.enabled` form, which Opus 4.7 rejects, and on older models it mislabels cells, the model-and-setting combinations being compared. The guide says to send the native Anthropic parameters instead: `thinking: {"type": "adaptive"}` and top-level `output_config: {"effort": ...}`. It also notes that this parameter surface has moved between releases, so it is usually worth re-checking the extended-thinking and effort docs at https://platform.claude.com/docs/en/build-with-claude/extended-thinking before patching a harness.